**Q: If our Windows admin policy for Claude Code is corrupted, I assume it just falls back to whatever the user has in HKCU. Is that how it behaves?**

No, not from Claude Code 2.1.282 on. That release changed how managed settings work on Windows and WSL. When an admin policy is present but invalid or unreadable, whether it sits in HKLM or in `managed-settings.json`, it keeps two other locations from applying: the user-writable HKCU settings and WSL's `/etc/claude-code` settings. The condition is that the admin policy is present. A damaged or unreadable policy still blocks those locations rather than letting them take its place.